A university student preparing for the Putnam worries about automated checking in both directions. One unreliable checker might throw out a sound proof, yet ignoring objections might let a broken one through. The math-olympiad skill, in Anthropic's claude-plugins-official repository, handles this with an asymmetric vote among its verifiers, the agents that attack a candidate proof.

The rule is 4-to-confirm and 2-to-refute. A proof needs four verifiers in its favor to be confirmed, while two against it are enough to refute it. The skill's reasoning is that one flaky verifier should not kill a correct proof, but two dissents do. If a single verifier objects to the student's argument and four accept it, the proof is confirmed. If a second verifier also objects, it is refuted.